**Why a tool can be missing from `tools/list` in MCP**

One tool may vanish from a client's `tools/list` result while the server's other tools remain usable. On the Streamable HTTP transport of Model Context Protocol (MCP) revision 2026-07-28, that is the required handling of a definition with a bad header annotation, such as an empty value or one placed on a `number` parameter. The client has to drop the offending tool so that valid ones keep working, and it is expected (SHOULD) to log a warning stating the tool's name and why it was rejected. The annotation concerned is `x-mcp-header`, which designates parameters to be mirrored into HTTP headers.